`install_apps.py`, the script in the m5-onboard skill (cwc-makers plugin) that pushes `.py` files onto an M5Stack device, accepts the shorthand `--src buddy` for the app bundle. It resolves the shorthand in a fixed order:

1. `$M5_BUDDY_DIR`, if set, an explicit override that always wins
2. the `buddy/device/` directory inside the repo
3. `~/Downloads/m5stack/buddy/device`
4. `~/Desktop/m5stack/buddy/device`

Most installs stop at the second location.